**Troubleshooting: Claude Account Email, Phone Number and Deletion Problems**

**Problem: I can't find a way to change the email address on my Claude account.**
Changing the email address associated with a Claude account is not possible at this time. Using Claude under another address means using a new account. When you create it, choose an address you will be able to access over the long term.

**Problem: I lost access to my account's email, I can't log in, and my Pro or Max subscription is still active.**
Write to the Support team from an address you do have access to, and cc the address that the Claude account uses. State that you want the subscription associated with that copied address cancelled. The team needs this confirmation in order to assist.

**Problem: I want to verify my new Claude account with the phone number I used on the old one.**
Ask the Support team to unlink the number from the old account. Make this request in the message where you cc the old account's email address. If you are also asking Support to cancel a subscription, the two requests go together.

**Problem: Settings > Account shows "Contact support" where I expected a "Delete account" button.**
In this case the deletion goes through the Support team. Reach out to them and request assistance with deleting the Claude account. Keep in mind that deletion is permanent.